"Where does my certificate even get used?" asks the developer of a surf school's lesson-booking agent. He has learned that the proxy in front of his MCP servers accepts plain WebSocket, and he wonders whether the certificate names matter.

They do. In MCP tunnels on Claude Platform (research preview), the proxy listens on plain WebSocket, and inner TLS is carried within that stream using the server certificate. For a manual Helm deployment he generates that certificate himself, and its subject alternative name (SAN) must include `*.<tunnel-domain>`. The extension file names the bare domain and the wildcard together:

```bash
cat > data/tls.ext <<EOF
subjectAltName = DNS:${TUNNEL_DOMAIN},DNS:*.${TUNNEL_DOMAIN}
authorityKeyIdentifier = keyid,issuer
extendedKeyUsage = serverAuth
EOF
```

Claude addresses each route as a subdomain, such as `docs.<your-tunnel-domain>`, which the wildcard matches.